The `contents` line in the Terraform configuration for Enterprise Frontier Safeguards (EFS, beta) on Claude models on Google Cloud (Google managed) should be kept so that a platform can review possible misuse. It sits in the `anthropic_cms` module block of `main.tf`:

```hcl
contents = "records_transcripts_cases"
```

With this value, the platform's bucket holds three things: records, which are encrypted copies of prompts and responses; Safety Cases; and readable text copies of flagged prompts and responses.